Three model tiers and three effort settings are on the shortlist for a birdwatching app that writes species notes with the Claude API. Testing every pairing means nine eval runs, and the developer wonders whether a shortcut is worth the bother.

A model × effort staircase walk, which steps along the edge of the cells that meet a preset quality floor, covers roughly tiers + effort notches cells where the full grid takes tiers × effort notches. Here that is about six against nine, and the cells left out are the expensive corner. How much money this saves depends on the eval. One measured program's entire grid cost about $20 all-in. If the birdwatching eval is similarly cheap, the walk's main benefit is discipline, a procedure that can be registered in advance, more than dollars.